# Timeline: The Webhook Events of One Recorded Zoom Meeting

Zoom reports stages of a meeting as webhook events, which are notifications sent to a subscribed endpoint. This illustrative timeline arranges the meeting and recording events listed in the webhooks reference of the Zoom plugin from Anthropic's knowledge-work-plugins repository.

**Beforehand.** Scheduling the meeting triggers `meeting.created`. A change to its settings triggers `meeting.updated`, and deleting it would trigger `meeting.deleted`.

**Opening.** `meeting.started` fires when the meeting begins, and `meeting.participant_joined` fires when a participant joins. In the plugin's Express handler example, a webhook body has an `event` field and a `payload` field, with the details under `payload.object`. For `meeting.started` the example reads `payload.object.topic`.

**In progress.** Cloud recording begins with `recording.started`. A pause is reported by `recording.paused` and a resumption by `recording.resumed`. The plugin describes the trigger for `recording.stopped` as "Cloud recording paused/stopped". A screen share is bracketed by `meeting.sharing_started` and `meeting.sharing_ended`.

**Closing.** A departure triggers `meeting.participant_left`, and the end of the meeting triggers `meeting.ended`. For that event the handler example reads `payload.object.uuid`.

**Afterwards.** `recording.completed` means that the recording has been processed and is available. The handler example responds by passing the details to a recording processor:

```javascript
case 'recording.completed':
  processRecording(payload.object);
  break;
```

**Cleanup.** Moving the recording to trash triggers `recording.trashed`. Restoring it from trash triggers `recording.recovered`, while permanent deletion triggers `recording.deleted`.